`VideoCallback` is the class that receives Zoom Video SDK frames in the Linux Qt example of the SDK Wrappers and GUI Integration guide, part of the partner-built Zoom plugin in anthropics/knowledge-work-plugins. It derives from `IZoomVideoSDKRawDataPipeDelegate` and overrides `onRawDataFrameReceived`, which is handed a `YUVRawDataI420*` for each frame. Inside the override, the frame's buffer, width and height go to the example's helper `convertYUV420ToRGB`, which returns a `QImage`.

```cpp
class VideoCallback : public IZoomVideoSDKRawDataPipeDelegate {
public:
    void onRawDataFrameReceived(YUVRawDataI420* data) override {
        QImage frame = convertYUV420ToRGB(data->getBuffer(),
                                           data->getWidth(),
                                           data->getHeight());
        // ...
    }
};
```